**Choosing between new features right away and a week-old Claude Code release**

Someone who wants support for new models the moment it ships should stay on Claude Code's default channel, `"latest"`. Someone who prefers to avoid releases with major regressions should pick `"stable"`, which serves a build that is usually around a week behind. Both are values of the `autoUpdatesChannel` setting, which governs auto-updates as well as the `claude update` command. Installations made through Homebrew, apt, dnf or apk select their channel another way (by cask or by repository) rather than through this key.